Replacing a stand-in tool with a real one adds a step to an async tool loop for the Claude Messages API. A stand-in can return a fixed string such as "api: 227 passed, 1 failed (test_login)", but an actual background test run produces output that is untrusted. Before that output goes back to Claude as the `content` of a `tool_result`, the `<` and `>` characters in it need handling, and the step is to escape those angle brackets.